On call one afternoon, Gareth sees the number of blocked Claude Code tool calls jump across several unrelated teams using auto mode. His alert for review failures stays quiet, so he starts hunting for risky commands.

He should also consider an outage. His alert watches the `classifier_verdict` attribute of the OpenTelemetry event `claude_code.tool_decision`, available in Claude Code v2.1.301 or later. The attribute records what the auto mode classifier decided about a call, and Gareth only alerts on `"unavailable"`, which marks a failed request to the classifier.

A classifier check that fails partway through can end as `"block"` instead. A partial classifier outage can therefore appear in telemetry as more blocks rather than as `"unavailable"`. Gareth adds a second alert on sudden rises in `"block"`, and he treats such a rise as either real blocks or failing checks until he has investigated.